**`MCP::Tool::Response.new` with `error: true`**

`MCP::Tool::Response.new` builds a tool's response in the Ruby Model Context Protocol (MCP) SDK. Passing an array with a text content item, followed by `error: true`, produces an error result. Such results are exempt from output schema validation, so a tool that declares an output schema uses one when it fails. The weather server example wraps the call in a helper:

```ruby
def error_response(text)
  MCP::Tool::Response.new([{ type: "text", text: text }], error: true)
end
```